**Who calls the environment work endpoints**

The environment work endpoints of the Claude API, among them the beta Poll for Work endpoint (`GET /v1/environments/{environment_id}/work/poll`), are invoked automatically by the pre-built environment worker. That worker is provided in the SDKs and the CLI, and it uses these endpoints to orchestrate sessions with self-hosted sandbox environments. They appear in the Claude API reference for information only, and a developer does not need to invoke them directly.